Suppose a C# program has downloaded a PDF from the Claude API and must now store its bytes somewhere. The Anthropic C# SDK returns the download as an `HttpResponse`, and any .NET `Stream` can receive the content, a local file being the common case. Three objects take part: the response, its content stream and the target stream. `ReadAsStream()` supplies the content stream, and `CopyToAsync` moves it into the target.

```csharp
using System.IO;
using Anthropic;
using Anthropic.Models.Files;

AnthropicClient client = new();

FileDownloadParams download = new() { FileID = "file_011CNha8iCJcU1wXNR6q4V8w" };

using var response = await client.Files.Download(download);
using var source = await response.ReadAsStream();
using var target = File.Open("summary.pdf", FileMode.Create);
await source.CopyToAsync(target);
```